`external_key_id` is the only path parameter of the Claude API's Delete External Key endpoint, a beta organization endpoint that deletes an external key config. It is a string containing the ID of the External Key, and its `maxLength` is 2048. The value fills the last segment of the route `/v1/organizations/external_keys/{external_key_id}`. An ID looks like `ekey_01AbCdEfGhIjKlMnOpQrStUv`.